Lena is a freelance developer who builds on Claude through her own Claude Console organization. A client on Claude Enterprise has asked for a report of every collection of Plugins in its organization, and she planned to prototype the report against her own account first.

That plan does not work. The report needs List Plugin Marketplaces (`GET /v1/organizations/plugin_marketplaces`), which lists the marketplaces that Plugins live in, and that endpoint is part of the Plugins API. The Plugins API is available to Claude Enterprise organizations only. It is not available to Claude Platform (Claude Console) organizations such as Lena's, and it is also not available to organizations with HIPAA readiness enabled.

She needs to run the report for the client's Claude Enterprise organization, after confirming that it does not have HIPAA readiness enabled. An Admin API key with the `read:plugins` scope is one credential the endpoint accepts.